**Who makes What If the Steward Built This, and what comes with it?**

What If the Steward Built This is a plugin listed in the Claude marketplace on claude.com, and its listing credits Lex from SigmaStudioz as the maker. The plugin includes one skill, which carries the plugin's name in lowercase with hyphens: `what-if-the-steward-built-this`. The listing describes that skill as something to use for succession or vendor access decisions that could leave a team unable to run a critical process itself. An "Add to Claude" link appears on the marketplace page, which is at https://claude.com/marketplace/plugins/what-if-the-steward-built-this.